**Overheard at the whiteboard: two engineers on the cost of a reopened session**

Priya and Tomás operate a self-hosted Claude Managed Agents server with risk detection turned on. In that feature, checks review agent sessions, and every review calls Claude Haiku 5.5.

**Tomás:** One of our support agents picked up yesterday's session again this morning and added to it. Last night's check already covered that session, so I assume we're finished with it.

**Priya:** We aren't. After the first check, risk detection checks daily, and a daily check takes in two groups: sessions created since the last check and sessions changed since the last check. Yours changed, so it belongs to the next one.

**Tomás:** So a session doesn't have to be new to be picked up.

**Priya:** Correct. Changing after a check is enough to put it in the following daily check.

**Tomás:** And who charges us for that review?

**Priya:** Our server's inference provider, the service that the server's model calls go through. Each review reaches Claude Haiku 5.5 by way of that provider, and the provider bills us for the calls.

**Tomás:** I looked for a rate on the risk detection pricing page, and it sent me to Model pricing.

**Priya:** Model pricing is where you find Claude Haiku 5.5's rates on the Claude API. Keep the two things apart in your head. That page tells you what the model costs on the Claude API, and the charges for our reviews arrive from our inference provider.

**Tomás:** Then in my notes I'll write the Claude API rates as the published reference and the provider as the party that bills us.